Idle background sessions used to reach a new Claude Code version at a rate of a few per minute. Version 2.1.206 dropped that pace and had the remaining idle sessions restarted onto the new version as background work. The component responsible is the supervisor, which manages the processes behind the sessions in the research-preview agent view, and it does this after it has restarted into the new version itself.